Picking up where the last run ended takes one stored string: the `first_id` of that run's final Compliance API Activity Feed response. Send it, unmodified, as `before_id`, and it remains valid even if the key was rotated in between. With the string in a shell variable, the call is:

```bash
curl --fail-with-body -sS -G \
  "https://api.anthropic.com/v1/compliance/activities" \
  -H "x-api-key: $ANTHROPIC_COMPLIANCE_ACCESS_KEY" \
  -H "anthropic-version: 2026-10-21" \
  --data-urlencode "limit=5000" \
  --data-urlencode "before_id=$SAVED_FIRST_ID"
```

This pattern is called a cursor-driven incremental read.